An engineer at a game studio, Sofia, is labelling each row of a spend report with who it belongs to. Some rows have no person's name or email at the spot where her code looks.

Rows from `anthropic_effective_spend_limits`, a data source in the Anthropic Terraform provider (public beta), describe their owner in `items.actor`, which holds one of two shapes. `user_actor` describes a person and has `deleted`, `email_address`, `name` and `user_id`, the user's tagged ID. `scoped_api_key_actor` has a single attribute, `scoped_api_key_id`.

Sofia's code has to handle both shapes:

```hcl
data "anthropic_effective_spend_limits" "all" {}

output "owners" {
  value = [for row in data.anthropic_effective_spend_limits.all.items :
    row.actor.user_actor != null ? row.actor.user_actor.user_id : row.actor.scoped_api_key_actor.scoped_api_key_id
  ]
}
```